Buried in a real-estate listing generator is a function that reads the raw body of each failed Claude API response and searches the text for certain phrases to decide what went wrong. The developer who inherited it wants to react to one specific cause of failure without that string matching.

Error codes in the SDK replace the function. Anthropic added them on November 4, 2026, so that code could handle one cause of an error without parsing the response body. Each API error carried the API's error code, message, and details. Each error code also had its own exception class, except in Go, where it was a constant.

The first step is to update to the latest version of the SDK, which error codes required. The developer then catches the exception class for the cause in question and logs the message and details from the error itself.